**Building the URL for archiving an agent on Amazon Bedrock**

Two values are needed to assemble the address in Anthropic's example for archiving a Claude Managed Agents agent on Amazon Bedrock: an AWS region and the agent's ID. The region goes into the hostname and the ID goes into the path, which yields `https://bedrock.$AWS_REGION.amazonaws.com/anthropic/v1/agents/$AGENT_ID/archive`. The request to the beta Archive Agent endpoint is therefore addressed to an `amazonaws.com` domain, namely the regional host `https://bedrock.$AWS_REGION.amazonaws.com`.